**A stop condition for scan retries**

A script that re-uploads unchanged plugin files through the Plugins API to obtain a fresh content scan needs a point at which it gives up. To find it, record why the first scan errored and compare that with the new scan's outcome. Uploading ends, and support should be contacted, when the new scan of those files also has `status` `errored` and carries the same `reason` as before.